**Worked example: which files does a Claude Enterprise CMEK key encrypt?**

Consider an eligible Claude Enterprise organization adopting customer-managed encryption keys (CMEK). This feature lets it encrypt certain new Claude data at rest, such as chats, projects, and files, with a key kept in its own cloud account in place of a key Anthropic manages.

The organization goes through three events in sequence. It asks its Anthropic account team for access, Anthropic enables CMEK, and its Primary Owner connects a key. An Owner could have made the connection as well. Three files are stored at different points along the way, and all three are of a kind that CMEK covers.

| File | When it was stored | Encrypted with the organization's key? |
|---|---|---|
| A | Before the request to the account team | No |
| B | After Anthropic enabled CMEK, before the key was connected | No |
| C | After the Primary Owner connected the key | Yes |

Anthropic's rule is that only content stored after the connection is encrypted with the key. File B shows that enablement alone is not enough, because it was stored while no key had been connected.

Suppose the organization later wants to withdraw its key. CMEK allows the key to be revoked, and the CMEK docs are where Anthropic explains what that revocation covers.